**Replacing a webhook signing secret in the Claude API**

When an organization webhook endpoint needs a new signing secret, the caller should be ready to save the value from the response, since that response is the only place the new secret is returned. There is also no overlap period: the previous secret ceases to work as soon as it is replaced. The call that does this belongs to the beta Organization endpoints and takes the webhook endpoint's ID in its path:

```
POST /v1/organizations/webhooks/{webhook_endpoint_id}/regenerate_signing_secret
```